**A colleague says context editing is completely off limits once you use `thread`. We only set `clear_thinking_20251015`. Do we have to drop it?**

That depends on its `keep` value, because your colleague's rule has one exception. Message threads (a beta on the Messages API, header `message-threads-2026-08-12`, that keeps the conversation on the server between requests) don't support context editing, except for `clear_thinking_20251015` with `keep: "all"`.

If that is your configuration, it can stay on threaded requests. `clear_thinking_20251015` with a different `keep` value falls outside the exception, as does every other kind of context editing. In those cases, either remove the context editing and use the thread, or keep it and send the full conversation without `thread`.